The cookbook-audit skill in the anthropics/claude-cookbooks repository gives an Anthropic Cookbook notebook an overall score written as X/20. The total comes from four dimensions, each scored out of 5:

1. Narrative Quality
2. Code Quality
3. Technical Accuracy
4. Actionability & Understanding

Each dimension appears in the audit report as X/5, in the order shown above.